A karaoke app checks lyric corrections with a tool that locates a line in the stored song and succeeds only if every character matches. On Claude Opus 4.1 it rarely missed. After the move to Claude Opus 5.6, the tool reports "not found" for lines that look identical on screen.

Invisible line breaks are a likely cause. For code coming from Claude Opus 4.1, string parameters in Claude Opus 5.6's tool calls keep their leading and trailing newlines. A value such as this one doesn't equal the same line without the final newline:

```json
{ "line": "Dancing under city lights\n" }
```

Check any tool that matches strings exactly. The karaoke developer has to decide whether a newline at either end is meaningful for this tool, and trim it before comparing if it isn't.